Running Claude Managed Agents sessions on one's own compute comes down to that compute claiming sessions from a queue of work. The queue is what the self-hosted sandboxes examples call a self-hosted environment. Developers who set up the older version of these examples from anthropics/claude-cookbooks will find the same arrangement in the anthropics/claude-quickstarts version: the environment still acts as the work queue, and the developer's compute still does the claiming.